Developers who wanted a Claude 3 model to work with outside tools and APIs could do so through the Anthropic Messages API, Amazon Bedrock, or Google Cloud's Vertex AI as of May 30, 2024. On that date Anthropic declared the capability generally available for every model in the Claude 3 family. Anthropic calls this capability tool use.